**Opening the plugin panel in Claude Code**

To reach the plugin panel, you need an interactive Claude Code session in a terminal. Type any of these three equivalent commands and the panel appears with the **Discover** tab selected:

```text
/plugin
/plugins
/marketplace
```

Sending the same command in a `claude -p` run gets only a reply that it isn't available in this environment. The main name is `/plugin`; the other two spellings are its aliases.